**How to change whether members can rate chats with thumbs up or down**

Suppose an Owner of a Claude Enterprise organization wants to change whether colleagues can send thumbs up or thumbs down feedback to Anthropic. The change is made with a toggle. The same holds for a Primary Owner, and it applies on the Team plan as well as the Enterprise plan. The toggle to switch belongs to the setting named "Rate chats".